**Q: I stream Claude's replies in Python. How do I nest `BetaFallbackState` with the stream's context manager?**

Put both in one `with` statement. `BetaFallbackState` belongs to client-side fallback (beta) and records which model took over after a refusal, one object per conversation:

```python
from anthropic import Anthropic, BetaFallbackState, BetaRefusalFallbackMiddleware

client = Anthropic(
    middleware=[BetaRefusalFallbackMiddleware([{"model": "claude-opus-4-8"}])],
)
state = BetaFallbackState()

with (
    state,
    client.beta.messages.stream(
        model="claude-opus-5-5",
        max_tokens=1024,
        messages=[{"role": "user", "content": "How do I prevent buffer overflows in C?"}],
    ) as stream,
):
    for text in stream.text_stream:
        print(text, end="", flush=True)
    response = stream.get_final_message()
print("\nServed by", response.model)
```

Text arrives through `stream.text_stream`, and `stream.get_final_message()` returns the complete response. Check its stop reason afterward, because some refusals aren't retried in a stream.